For Google's measurement products, the tool names are `google_analytics`, `google_search_console` and `google_tag_manager`. For advertising platforms, each name ends in `_ads_analytics`: `amazon_ads_analytics`, `bing_ads_analytics`, `chatgpt_ads_analytics`, `google_ads_analytics`, `linkedin_ads_analytics`, `meta_ads_analytics`, `tiktok_ads_analytics` and `walmart_ads_analytics`. These eleven tools, three for measurement and eight for ad platforms, are listed for Adspirer Marketing Analytics & Attribution, a plugin in the Claude marketplace that reads and analyzes advertising data but cannot change it.